One hour is the cutoff in both ways that self-hosted Claude Managed Agents recovers a timed agent run. When all servers come back from an outage, the most recent missed run starts provided that it's under an hour late, and earlier missed runs don't start. When a run meets a rate limit or another temporary error, the server tries again at 2-minute intervals for as long as an hour, unless the schedule fires more often than hourly, in which case there's no retry. Both rules govern scheduled deployments.